Claude Fable 5 gives its best results when it is assigned work at the top of a team's difficulty range. The recommended starting point is a task harder than anything you would hand to prior models. Rather than defining every detail yourself, have Claude Fable 5 scope the task, ask clarifying questions about it, and then carry it out. Testing the model only on simpler workloads tends to undersell its capability range.